Hana, running Claude Code v2.1.359, captured a heap snapshot with `/heapdump` to chase persistent high memory use. She suspects some huge piece of conversation text is the culprit, but when she inspects the snapshot, the message text isn't there.

That omission is the behavior on Claude Code v2.1.359 or later: the snapshot leaves out message text. To see the text that is using the memory, Hana first makes sure Remote Control is off, then runs this in a terminal session:

```
/heapdump --with-text
```

The flag raises the stakes for the output file. A `.heapsnapshot` made with `--with-text` contains her full conversation and credentials, in addition to names from her data such as file names. She must not share it or attach it to a public issue; she examines it herself on her own machine.